**Location metadata is disabled in our Claude Desktop on 3P config. Which clock does Claude go by now?**

That depends on where Claude is working. With the managed-configuration key `locationMetadataEnabled` set to `false`, Claude isn't told the user's time zone. In a chat, the commands that Claude runs go by UTC.

A task or a Code session running on the user's computer behaves differently: it still goes by that computer's clock, even with the key off. Disabling location metadata therefore doesn't move everything to UTC. A user may see a command in a chat report UTC while a task on the same user's computer follows the machine's own time.